Credentials, region and API version all get settled while a Rust program builds its client for Claude on Amazon Bedrock. Credentials come from the default AWS providers, such as the `AWS_ACCESS_KEY_ID` and `AWS_SECRET_ACCESS_KEY` variables or `~/.aws/credentials`, through `bedrock::ClientBuilder::from_env()`. The version needs attention for models numbered 4.6 or lower, such as `global.anthropic.claude-opus-4-6-v1`, which don't support `2026-10-21` on Bedrock.

```rust
let client = bedrock::ClientBuilder::from_env()
    .region("us-west-2")
    // Required for models numbered 4.6 or lower
    .default_header("anthropic-version", "bedrock-2023-05-31")
    .build()?;
```

In the Anthropic Rust SDK, `.default_header` is what supplies `bedrock-2023-05-31` for those models.